No request body is needed to create an end customer's Verification Portal link on Claude Platform on AWS, but a beta header is. Code that reads the result can look for the same `url` and `expires_at` fields that the `action_urls` endpoint provides. What changes on AWS is the path and the header: call `POST /v1/user_profiles/{id}/enrollment_url` with the user profile's ID.

```
POST /v1/user_profiles/{id}/enrollment_url
anthropic-beta: user-profiles-2026-08-18
```